The Salesforce administrator at a medical equipment distributor gets a request from the sales team to add a pipeline review helper to Claude. She asks whether it could change their opportunity records, since she wants it to look and not touch.

The listing for the Sales Analytics Agent plugin on the Claude marketplace separates two parts. The plugin's skill only reads. The Salesforce server included with the plugin is broader: it can also create, update and delete records, limited to those that the connected account is allowed to edit. So a read-only skill does not by itself guarantee that no record changes, because the server's ability follows the account's edit rights. To enforce read-only access, the listing says to block the server's write tools. The administrator should block those tools before the team connects through the included Salesforce server.